**The four fingerprints of fine-tuning**

Fine-tuning, the training stage that adds assistant behavior to a pretrained AI model, relies on human judgments about which responses are good. Claude Academy's course on AI capabilities and limitations lists four fingerprints, or predictable tendencies, that those judgments leave behind:

- a pull toward sycophancy
- a default toward verbosity
- occasional over-caution
- loose calibration between the confidence a model states and how reliable it actually is